An online education company is reorganizing its repositories over a weekend, and the platform team wants no employee's Claude automation to start during that time. The company's Claude Enterprise IP allowlist (the beta feature that limits covered apps to listed IP ranges) won't help, because cloud scheduled tasks keep starting runs even for blocked users.

One organization-wide setting stops new runs for every member, and an owner can turn it off:

1. In claude.ai, go to **Organization settings** and open the **Capabilities settings** page (https://claude.ai/admin-settings/capabilities).
2. Find the **Remote sessions** section.
3. Turn off **Scheduled tasks**.

The setting has one exception. Scheduled tasks that belong to Claude in Slack can keep running after it is turned off, so the team shouldn't count on it to pause those.